**Sending a teammate directly to a Claude Code plugin install in VS Code**

When a teammate who uses Claude Code in VS Code should install a particular plugin, you can hand them a link that goes directly to that plugin's install step. They open it, VS Code shows the plugins dialog for that plugin, and installation waits for their scope selection. The link to build is the VS Code extension's `install-plugin` URL, whose base is shown below. Append the plugin's name in the `plugin` parameter and, if needed, the marketplace's source in `marketplace`.

```text
vscode://anthropic.claude-code/install-plugin
```